**Design note: keeping Claude thinking blocks in an agent's history**

*Context.* Our inventory agent calls tools through the Claude API with thinking on, and it may switch models or platforms partway through a conversation. Thinking is the work Claude does before answering, and a thinking block is the part of a response that represents it.

*Decision 1: store thinking blocks and return them.* During a tool loop, sending the blocks back is required. Outside a tool loop it is recommended rather than required, since models that keep earlier blocks draw on that reasoning. We return them in both cases.

*Decision 2: never edit or filter blocks on a switch.* Blocks may go to a different model or platform, and they should go unchanged. If the receiving model can't read a block, the API drops it and charges nothing for it. The reasoning in a dropped block does not reach that model, so not every switch keeps the reasoning.

*Decision 3: the platform choice stays open.* Thinking has stable status on the Claude API, Amazon Bedrock (bedrock-runtime included), Claude Platform on AWS, Microsoft Foundry, and Claude Models on Google Cloud in both its Anthropic managed and Google managed forms. The feature is ZDR eligible, and restrictions apply to Covered Models.

*Decision 4: label block text as a summary in our logs.* A different model condenses Claude's full thinking into the text we see. It keeps the key ideas, but it is not the raw thinking, so our log field is titled "thinking summary".